**Q: I assumed HIPAA status in Managed Agents was decided piece by piece, with agents, sessions and sandboxes each rated separately. Which pieces pass?**

None of them do, and the status isn't split up that way. Claude Managed Agents, currently in beta, is not eligible for HIPAA, and that applies to all of its sub-features at once. Cloud sandboxes, which you configure through environments with `type: cloud`, are one of those sub-features, so they are not HIPAA eligible either. Using a narrower slice of the product doesn't change the outcome. The status covers the `/v1/agents`, `/v1/sessions` and `/v1/environments` endpoints alike. Don't confuse it with the zero data retention (ZDR) status, which does have a carve-out for self-hosted Managed Agents under Legacy ZDR. HIPAA has no matching exception.